Developers who build Claude Agent SDK applications in TypeScript or Python have a job at each end of the work: scaffolding the project at the start, and later verifying the application against best practices. One plugin on the Claude plugin marketplace is presented as a development kit that handles both ends and streamlines the whole lifecycle between them. It is the Claude Agent SDK Development Plugin, and its name on the marketplace is Agent SDK Dev.